**Q: We attach `fast-mode-2026-02-01` to every call out of habit. Harmless on Claude Models on Google Cloud (Google managed), right?**

A: No, remove it on that platform. Fast mode doesn't need the `fast-mode-2026-02-01` beta on Claude Models on Google Cloud (Google managed), so sending it gains you nothing. It can also break refusal handling: a standard-speed request that includes the beta returns a 400 error. With client-side fallback, the SDK's refusal fallback middleware would send the beta again on its retry, so a standard-speed retry to the fallback model would fail. The same guidance applies when you write the retry yourself, so check that your own code doesn't add the beta to the second request.